A limited research preview came before the April 30, 2026 public beta of Anthropic's vulnerability scanning and patch drafting product for Claude Enterprise customers. The two stages used different names. At the public beta the product was called Claude Security, while during the research preview it had gone by the name Claude Code Security.